**Writing a wrapper for fetching an external key from the Claude API. What inputs do I validate? I assumed the version header was mandatory.**

For the Claude API's Get External Key endpoint, `GET /v1/organizations/external_keys/{external_key_id}`, there is one path parameter to check. `external_key_id` is a string holding the ID of the External Key, and its maximum length is 2048, so your wrapper can reject anything longer before sending.

The assumption about the header doesn't hold here: `anthropic-version` is an optional string on this endpoint. The curl examples for the endpoint do send it, as `anthropic-version: 2026-10-21`, so let callers pass a value, but your validation has no need to fail when it is missing.